**`list_subagents()` and `get_subagent_messages()`**

`list_subagents()` and `get_subagent_messages()` are session helpers added in version 0.1.60 of the Claude Agent SDK for Python. They read subagent transcripts, which made it possible to inspect the message chains of subagents spawned during a session. Version 0.1.60 also changed `delete_session()`: the function began removing the sibling subagent transcript directory along with the session file, matching how the TypeScript SDK behaves.